**Troubleshooting delegation in a Claude Managed Agents multiagent session**

These entries apply to an orchestrator agent with a `multiagent_20261001` block under the beta `managed-agents-2026-04-01`. The orchestrator is the agent that delegates, and workers are the agents listed in its `subagents.predefined_agents`.

**First step: watch the delegation happen.** The session event stream shows it live. Follow the `thread_created`, `thread_message_sent` and `thread_message_received` events while the session runs.

**Symptom: an edit to the worker's definition has no effect.**
The `predefined_agents` list was snapshotted when the orchestrator was last created or updated. Update the orchestrator, or create it again, after each change to a worker.

**Symptom: the orchestrator's briefs don't match what the workers are set up to do.**
Workers' system prompts are invisible to the orchestrator. Its `create_agent` tool accepts an agent name and a task string, and its picture of worker behavior comes entirely from its own system prompt. The server does not check that this description agrees with the workers' real prompts, so compare the two texts yourself and revise whichever is wrong. When the team has several worker types, name each of them explicitly in the orchestrator's prompt.

**Symptom: work lands on agents you never listed.**
Two features of `multiagent_20261001` are enabled by default. With inline agents, the orchestrator defines agents of its own, and they would run on the orchestrator's model instead of the cheap one. With workflow runs, the server executes an orchestrator-written program that runs many agents and merges what they return. Setting `subagents.inline_agents` and `workflows` to `{"type": "disabled"}` closes both paths.